**Q: I manage a fund. I assume `chronograph-gp-meeting-prep` is meant to help GPs like me get ready to meet our investors?**

No, it works in the other direction. In the Chronograph LP plugin, listed in the Claude marketplace, `chronograph-gp-meeting-prep` is an LP-side skill: the user is the LP (the investor), not the GP (the fund manager). The "GP" in the name refers to the person the user is going to meet. To prepare an LP for that meeting, it reviews the fund's latest reporting, surfaces what changed since the last period, and drafts prioritized questions for the GP meeting. The agent of the same name is likewise described as an LP-side meeting preparation agent.